**Q: When does PR Steward comment, and is the text fixed? I'd like to match it with a script.**

PR Steward, the Claude agent that works on GitHub pull requests you open, leaves two kinds of comments. The first time it starts on a pull request, it posts one headed **Claude PR Steward**. After that, each piece of work gets a progress comment beforehand and another afterward. In the case of a failing test, the earlier one says what it plans to do, and the later one says what changed and how to undo it.

Don't match on exact text. Claude writes the progress comments, so their wording varies. The first comment's emoji and opening words also change between pull requests.